`check_jti` is an optional boolean on `anthropic_federation_issuer`, the Anthropic Terraform provider resource for a registered external OIDC identity provider. It decides whether the jwt-bearer exchange enforces JTI single-use, meaning replay protection, for tokens from that issuer. The default is true. Its reach is limited to assertions that carry a `jti` claim: a token with no `jti` is accepted with no single-use enforcement.

```terraform
resource "anthropic_federation_issuer" "example_federation_issuer" {
  issuer_url = "https://token.actions.githubusercontent.com"
  name       = "github-actions"
  check_jti  = true
}
```